**Making sure tests run before Claude Code stops**

To prevent incomplete work and hold to quality standards, a Claude Code plugin can check for test runs before stopping. The check is a Stop hook of type "prompt", matched with "*", that asks for a transcript review. It applies when the Write/Edit tools changed code, and it blocks with the reason 'Tests must be run after code changes' if no tests were run. The prompt text is:

```
Review transcript. If code was modified (Write/Edit tools used), verify tests were executed. If no tests were run, block with reason 'Tests must be run after code changes'.
```

In the "Common Hook Patterns" file of Anthropic's plugin-dev plugin, this is the Test Enforcement pattern.